**Which lines make up the equity section in the balance sheet format from Anthropic's financial-statements skill?**

Five lines, followed by a subtotal and the closing total of the balance sheet. The skill, found in the finance plugin of the knowledge-work-plugins GitHub repository, presents them this way:

```
Stockholders' Equity
  Common stock
  Additional paid-in capital
  Retained earnings (accumulated deficit)
  Accumulated other comprehensive income (loss)
  Treasury stock
Total Stockholders' Equity

TOTAL LIABILITIES AND STOCKHOLDERS' EQUITY
```

Two of the labels carry a parenthetical alternative: retained earnings may be an accumulated deficit, and accumulated other comprehensive income may be a loss. Treasury stock is the last item before the subtotal. The reference format ends with total liabilities and stockholders' equity, which is the final line of the statement.